Marisol's program joins a remote cooking class on a Linux machine. It has to receive the chef's camera feed and also the recipe slides the chef shares, and calling `startVideo()` on the video helper only starts her own camera.

The Zoom Video SDK for Linux delivers other people's streams through pipes, as the Zoom plugin's SDK architecture guide in anthropics/knowledge-work-plugins explains. She takes the `IZoomVideoSDKUser*` from a callback such as `onUserJoin`, asks that user for an `IZoomVideoSDKRawDataPipe*`, and subscribes a delegate, the object that receives the callbacks:

```cpp
IZoomVideoSDKUser* user = /* get from onUserJoin */;
IZoomVideoSDKRawDataPipe* pipe = user->GetVideoPipe();
pipe->subscribe(ZoomVideoSDKResolution_720P, videoDelegate);

IZoomVideoSDKRawDataPipe* sharePipe = user->GetSharePipe();
sharePipe->subscribe(ZoomVideoSDKResolution_720P, shareDelegate);
```

`GetVideoPipe()` supplies the chef's video. The slides, being a screen share, are subscribed to in the same way through `GetSharePipe()`.